A site reliability engineer is preparing a remote host for teammates who will open Code sessions over SSH from Claude Desktop on 3P, the app running on a third-party inference provider. He needs to know where on the host the AWS files are looked for.

That follows from `inferenceBedrockAwsDir`, the folder with AWS config and credentials. Sessions over SSH read the files from the same folder under the user's home folder on the host. A local value of `~/claude-aws` means each user needs `claude-aws` in their home folder there.

Two cases need a launcher. One is a folder that isn't inside the home folder on the local computer. The other arises with `inferenceBedrockProfile` unset: the `default` profile is then used, but never from `~/.aws`, where a launcher is needed too. The Bedrock Mantle provider ignores both keys.